**Why a delegated task doesn't see an invoked skill**

Invoking a skill in a Claude Code conversation and then delegating a task can lead to a surprise: the subagent doing the work has no view of that invoked skill. The cause is that subagents start with a clean context, unless the subagent is a fork and so begins from a copy of the conversation. For one that starts clean, finding and invoking skills depends on having the Skill tool.